To collect non-sensitive details from a user through a form in the client, a Model Context Protocol (MCP) server must supply two things in its `elicitation/create` request: text describing what it wants, in the `message` string, and a description of the fields, in `requestedSchema`. It may also set `mode`, but that field can be left out and, when present, can only be `"form"`. The 2026-07-28 MCP specification names this set of parameters `ElicitRequestFormParams`. Sensitive information falls outside its purpose, since form mode is intended for non-sensitive input only.